**OTLP exporter setup pages, language by language**

An OTLP exporter pointed at your observability platform takes the place of the console exporter when Anthropic SDK spans should go to that platform. OpenTelemetry's own documentation covers the setup for each language:

- Python: `opentelemetry.io/docs/languages/python/exporters/`
- TypeScript: `opentelemetry.io/docs/languages/js/exporters/`
- .NET: `opentelemetry.io/docs/languages/dotnet/exporters/`
- Go: `opentelemetry.io/docs/languages/go/exporters/`
- PHP: `opentelemetry.io/docs/languages/php/exporters/`
- Ruby: `opentelemetry.io/docs/languages/ruby/exporters/`
- Rust: `opentelemetry.io/docs/languages/rust/exporters/`

Java is the exception to that pattern, since its instructions are on the SDK configuration page at `opentelemetry.io/docs/languages/java/configuration/`.